A developer starting a fresh project in Anthropic's Fable and Mythos tier has one question to settle first: is the organization verified for Mythos access? If it isn't, the model ID to send to the Claude API is `claude-fable-5-2`. A verified organization prefers `claude-mythos-5-2`. Projects pinned to an earlier release can keep their IDs, since the previous Claude Fable 5.1 still answers to `claude-fable-5-1`, and the earlier Claude Fable 5 and Claude Mythos 5 answer to `claude-fable-5` and `claude-mythos-5`.